Customer support response times drop from 30 minutes to seconds in one deployment described by Anthropic's guide "Building effective AI agents." The same platform works in over 45 languages, according to the guide, which presents the case under the label "High-resolution automated support at scale." The agent behind these numbers is Fin, built by Intercom and powered by Claude.